**Q: My Zoom RTMS bot's connection drops right after the handshake. That points to my signature or timestamp, right?**

Yes, those are the first two things to check. In the RTMS Bot guide of the partner-built Zoom plugin, a connection that closes immediately after the handshake is the symptom of "Signaling Handshake Fails". An RTMS (Real-Time Media Streams) bot opens a signaling WebSocket, generates an HMAC-SHA256 signature, sends a handshake message and receives a session confirmation.

The guide says to verify that your HMAC signature generation matches the Zoom docs, and to check that the timestamp is current and not stale. If both are correct, it also has you compare `WEBHOOK_SECRET_TOKEN` with the Zoom Marketplace configuration and check whether the signaling URL has expired.